Message threads clash with duplicate sends on the Claude API. A thread lets follow-up calls in a conversation transmit only new messages, and it conflicts with any technique that sends one call twice, a hedged request or a client retry being the typical cases. Duplicate sends are not the only risk: every latency technique in play should be checked against the thread's field rules and its list of unsupported features.